`model-check`, the command in anthropics/claude-cookbooks that validates Claude model usage in pull requests, names four models as the current public list: `claude-opus-5-5`, `claude-sonnet-5-5`, `claude-fable-5-1` and `claude-haiku-4-5`. It does not treat that list as final. Claude fetches the models overview page at https://platform.claude.com/docs/en/about-claude/models/overview.md, and the command says to "trust the fetched page if it differs".